A team lead named Dev wants everyone's Claude Code sessions to resume on their own after a claude.ai usage limit resets. He commits this to the repository's `.claude/settings.json`, and teammates then report that their sessions stopped resuming:

```json
{
  "autoContinueAtUsageLimit": true
}
```

The location is the problem. Claude Code (v2.1.234 or later) reads `autoContinueAtUsageLimit` from three places only: user settings in `~/.claude/settings.json`, the `--settings` flag, and managed settings that an organization deploys. When none of the three sets the key, a project file (`.claude/settings.json`) or local file (`.claude/settings.local.json`) that sets it is not ignored. It turns automatic continue off.

Dev should delete the key from the repository, since the default is already `true`. To set it explicitly, it belongs in user settings, `--settings`, or managed settings.